Nadia is building a small internal dashboard that shows the health of her university department's plugin collections. She wants to tell apart two failures: one plugin is broken, or the whole upload could not be examined.

The report returned by Validate Plugin Marketplace Archive (`POST /v1/organizations/plugin_marketplaces/validate_archive`) makes the distinction with `manifest_error`. This field is set when nothing could be validated: the archive (or repository) could not be read, or `marketplace.json` is missing, malformed or over a limit. Otherwise it is null. Its companion `manifest_error_code` is a stable identifier for that error, such as `marketplace_sync_manifest_not_found`, and is null whenever `manifest_error` is null. Nadia can display the text and branch on the code, while individually skipped plugins appear under `plugin_errors`.

Access to the Plugins API is restricted to Claude Enterprise organizations. Claude Platform (Claude Console) organizations and organizations with HIPAA readiness enabled do not have it.